One type family can serve both headlines and body text; a second is optional, and if used it must be clearly distinct from the first. The choice should be deliberate rather than a fallback to default families, and the type scale should be clear, with weights, widths and spacing set intentionally according to the default guidance of The Elements of Typographic Style. Type used as a headline or visual element should be active in the design, not a neutral delivery vehicle. These rules come from the frontend-design skill in anthropics/claude-plugins-official, which holds that typography carries a page's personality.